**Why is `auto_raise` null on rows in `anthropic_beta_effective_spend_limits`?**

In the Anthropic Terraform provider, `items.auto_raise` is the `auto_raise` of the limit that the row's `spend_limit_id` identifies, and it describes an automatic raise of that limit. It is `null` unless two conditions hold together. First, the row's `source` must be the member's own per-user limit, meaning type `user`. Second, that per-user limit must have an automatic raise. A row whose limit comes from any other kind of source shows `null`, and so does a per-user limit without an automatic raise.